**Where do I set display width and height for the browser toolset?**

There is nowhere to set them. Claude's browser use tool, added to `tools` as a `browser_toolset_20260801` entry, declares no display dimensions at all. Claude works out how large the viewport is from the screenshots that your application returns in `tool_result` blocks.

That makes your screenshots the effective size declaration, so keep them at one consistent size. The `x` and `y` values in Claude's coordinate targets are pixels in the space of a full-viewport `screenshot`, and that space is the one Claude has inferred from your images. If you resize screenshots before returning them, aim for the same output size each time.